**Pre-launch checklist for keep-tail compaction**

Keep-tail compaction (beta) on Claude Platform summarizes a conversation's older messages while recent turns stay verbatim. Confirm these items before enabling it.

**1. The model is supported.** On the Claude API, the supported IDs are:

| Family | Model IDs |
| --- | --- |
| Fable | `claude-fable-5-2`, `claude-fable-5-1`, `claude-fable-5` |
| Mythos | `claude-mythos-5-2`, `claude-mythos-5-1`, `claude-mythos-5`, `claude-mythos-preview` |
| Opus | `claude-opus-5-6`, `claude-opus-5-5`, `claude-opus-5`, `claude-opus-4-8`, `claude-opus-4-7`, `claude-opus-4-6` |
| Sonnet | `claude-sonnet-5-6`, `claude-sonnet-5-5`, `claude-sonnet-5`, `claude-sonnet-4-6` |
| Haiku | `claude-haiku-5-5` |

**2. The platform offers it.** Beta access exists on the Claude API, Amazon Bedrock, Amazon Bedrock (bedrock-runtime), Claude Platform on AWS, Claude Models on Google Cloud (Google managed) and Microsoft Foundry. Check the model against the platform too: Claude Opus 5.6 is listed for `bedrock-runtime` but not for Amazon Bedrock. On `bedrock-runtime`, call the InvokeModel API and put the beta in the body of the request.

**3. The compaction request has the right contents.** It is a Messages API call whose `messages` hold the older part of the conversation and nothing more. It adds `"compaction": { "type": "summarize" }` beside the usual fields, such as `"model": "claude-opus-5-6"` and `"max_tokens": 16000`.

**4. The beta appears twice.** `compact-2026-09-04` belongs on the compaction request and also on the request that continues from the returned block.

**5. The cut never separates a tool call from its result.** Either both are summarized or both are kept. Test the case where the older messages finish on an `assistant` turn with a tool call still waiting for its result. The API rejects such a compaction request, so your code has to choose a different cut.